To switch on an early-access capability for a warehouse robot's troubleshooting agent, a C# developer began writing her own HTTP wrapper just to attach one extra header. The Anthropic C# SDK covers this with a request property.

Any Claude API feature behind an `anthropic-beta` header is enabled by setting `Betas = ["<beta-flag>"]` on the `MessageCreateParams` from `Anthropic.Models.Beta.Messages`, then sending the request through `client.Beta.Messages.Create(...)`. Her feature is context editing, a beta that she configures to clear tool uses, and its flag is `context-management-2025-06-27`. The flag `compact-2026-01-12` is the wrong one here, since it belongs to `BetaCompact20260112Edit`.

```csharp
using Anthropic;
using Anthropic.Models.Beta.Messages;

AnthropicClient client = new();

var response = await client.Beta.Messages.Create(new MessageCreateParams
{
    Model = "claude-opus-5-6",
    MaxTokens = 4096,
    Betas = ["context-management-2025-06-27"],
    ContextManagement = new BetaContextManagementConfig
    {
        Edits = [new BetaClearToolUses20250919Edit { Keep = new BetaToolUsesKeep(3) }]
    },
    Messages = [ new BetaUserMessageParam { Content = "Why did the arm stop?" } ],
});
```